The `description` field in an Agent Skill's `SKILL.md` frontmatter has to tell Claude two things: what the Skill does and when to use it. Agent Skills are packages of instructions and resources that Claude loads when relevant. The field is required, must be non-empty, is capped at 1,024 characters and cannot contain XML tags. For a custom `pdf-processing` Skill, it covers both parts like this:

```yaml
description: Extract text and tables from PDF files, fill forms, merge documents. Use when working with PDF files or when the user mentions PDFs, forms, or document extraction.
```